When a server goes down, an on-call engineer wants one command that opens a video call right away, with no calendar slot to fill in.

Zoom calls this an instant meeting: it starts immediately and has no fixed time. The example in the Zoom plugin, a partner-built Claude plugin in anthropics/knowledge-work-plugins, creates one with `"type": 1` and leaves out both `start_time` and `duration`. Besides the type, the body holds only a `topic` and a `settings` object with `join_before_host`, `waiting_room` and `approval_type`:

```bash
curl -X POST "https://api.zoom.us/v2/users/me/meetings" \
  -H "Authorization: Bearer ACCESS_TOKEN" \
  -H "Content-Type: application/json" \
  -d '{
    "topic": "Quick Team Sync",
    "type": 1,
    "settings": {
      "join_before_host": false,
      "waiting_room": true,
      "approval_type": 2
    }
  }'
```

The engineer supplies a Server-to-Server OAuth token in place of `ACCESS_TOKEN` and can change the topic to name the outage.